**Q: What's Ask Aya for?**

A: Ask Aya is the AI support system of the National Domestic Workers Alliance (NDWA), built on Claude. Alistair Stephenson, NDWA's Chief Strategy and Impact Officer, described it to Anthropic as "built by and for domestic workers." By his account, it exists to help a nanny, a cleaner, or a home care worker get through a hard moment at work and advocate for themselves. The situations he named are the ones where a worker is alone, unsure, or afraid to ask someone else. Domestic workers often work in isolation and have no HR department to bring such questions to.